A freelance developer has built a small server that lets AI assistants look up a client's product catalog, and she hosts it with Alpic.ai. The latest release is misbehaving, and she also wants to know how much the server is being used. She would like to look into both questions from Claude.

The Alpic listing in the Claude marketplace is meant for this kind of job. Its description reads "Manage your MCP Servers and MCP Apps hosted on Alpic," and it covers three activities: managing projects, debugging deployments, and checking analytics. It applies to any MCP server and MCP App that the user hosts with Alpic.ai, so her catalog server qualifies because Alpic hosts it. She finds it at claude.com/marketplace/plugins/alpic and selects "Add to Claude," which opens in a new tab.